**Why did accented and non-English characters turn into `?` after Claude edited my file on Windows?**

*The files are UTF-8 with a BOM, and Claude Code was doing text replacements through PowerShell. Will updating fix them?*

Updating helps with future edits only. Claude Code 2.1.359 (January 5, 2027) improved its PowerShell guidance on Windows so that Claude is less likely to turn non-English text into `?` when replacing text in UTF-8 files with a BOM (byte order mark). Two limits come with that. Files that were already changed aren't repaired, so you'll need to restore those yourself. The change also made the problem less likely without ruling it out, so look over such edits.